An application using threshold compaction, the Claude Messages API beta that summarizes older context automatically, gets a successful response, yet the summary stops midway or never appears. No error points to the cause, because the API does not return one for this failure. The setting to check is the request's token limit, which caps the summary too and may be set too low. Go and C# call it `MaxTokens`, PHP and Java call it `maxTokens`, and the API parameter is `max_tokens`.